The Skills API distributes Agent Skills at workspace scope. A Skill uploaded through the API becomes available to all members of that workspace. The API includes endpoints for upload, versioning, and management. One platform condition applies to the sharing rule: on Claude Models on Google Cloud (Anthropic managed), sharing works differently, so the workspace-wide behavior should not be assumed there.